The `legal-hold` skill in the litigation-legal plugin of Anthropic's claude-for-legal repository does not enforce preservation. Its role is to issue the hold notice, while IT and the custodians do the actual preserving. When a custodian leaves the company, the skill flags the departure so that IT can preserve the material at system level, but it never reaches into those systems itself.